**Starting from zero with a new customer on Linked billing. What has to exist before any OAuth happens?**

A user profile has to exist first. That is a record in your own Claude organization that stands for one of your customers. For Linked billing (Claude Platform OAuth beta), you create one profile for each Claude organization that will link. With the Anthropic Python SDK:

```python
client = anthropic.Anthropic()

profile = client.user_profiles.create(
    name="Example Customer Inc.",
    external_user_details={"reference_id": "cust_2abc3def"},
)

print(profile.id)
```

The `name` labels the customer, and `reference_id` is your own ID for them. If the customer already has a profile, skip this step and link that one, provided it isn't archived. An organization that Anthropic has limited to billing customers must also send `"access_type": "passthrough"`, which this code leaves out.